While provisioning a customer-support agent from a terminal, a developer pipes the credential settings into the command. It finishes without an error, yet the permission she asked for is absent from the result.

She is creating a `wag` credential for workload authorization grants (beta), through which a self-hosted Claude Managed Agents server gets an OAuth token per agent. Some releases of the `ant` CLI drop `scope` from standard input silently, so `auth` belongs in the `--auth` flag:

```bash
ant beta:vaults:credentials create \
  --vault-id vlt_011CZkZDLs7fYzm3hXhGLUvx \
  --display-name Tickets \
  --beta managed-agents-2026-04-01,self-hosted-2026-12-01 \
  --auth '{type: wag, mcp_server_url: "https://mcp.example.com/tickets", scope: "tickets:read"}'
```

Both betas are named because `--beta` replaces the default beta instead of adding to it. The credential that lost its scope should be deleted before she adds it again this way.